# Troubleshooting: No "Share" Option for a Skill in Claude

**Symptom.** You created a skill in Claude, but you can't find a way to share it with colleagues.

**Check your plan.** Skill sharing exists on Team and Enterprise plans. Sharing with a group is narrower: it's Enterprise-only, uses a group your organization has already set up, and needs the "Share with groups" toggle.

**Check where you're looking.** Go to Customize > Skills and click the three-dot menu (...) beside the skill you created. "Share" is in that menu. From there you pick specific people by name or email, or a group, and click "Share."

**Check that skills are on for the organization.** The "Policy" tab in Organization settings > Plugins & skills needs both "Skills" and "Cloud code execution and file creation" (also called "Code execution and file creation") enabled. Team organizations have the feature on by default, while an Enterprise owner has to verify both settings.

**Check the sharing toggles.** The "Share" button stays hidden until an owner enables at least one sharing toggle on that same tab. The defaults are:

- Skill sharing is on for Team plans and for Enterprise plans that haven't set a skills preference.
- Skills and skill sharing are both off for organizations with HIPAA readiness or other regulated configurations, and an admin can enable them.
- "Share with organization" and "Share with groups" are off.

**Check your role.** In an organization that uses custom roles, your role also needs the "Share skills with groups" capability.

If the option is still missing, ask your organization owner.